**Q: I'd like a little activity feed of commits and pull requests my agent makes. Do I have to parse the git output myself in the TypeScript Agent SDK?**

`BashOutput`, the `Bash` tool's result type, has an optional `gitOperation` object that reports these operations in structured form. Its four members are all optional:

- `commit` has a `sha` and a `kind` of `committed`, `amended` or `cherry-picked`.
- `push` has a `branch`.
- `branch` has a `ref` and an `action` of `merged` or `rebased`.
- `pr` has a `number`, an optional `url`, and an `action` of `created`, `edited`, `merged`, `commented`, `closed`, `reopened`, `ready`, `draft`, `auto-merge-enabled` or `auto-merge-disabled`.

Claude Code reports a `gh pr reopen` command as the `reopened` action, which requires Agent SDK v0.3.234 or later.